**Does cypress-cloud-mcp work even without the Cypress Cloud MCP tools?**

No. The `cypress-cloud-mcp` skill, part of the Cypress plugin for Claude, is built around the tools of the Cypress Cloud MCP server, and it uses them to answer questions about data recorded in Cypress Cloud. Its description sets two conditions for using it. The Cypress Cloud MCP tools have to be available, and the user has to be asking about something like Cypress Cloud runs or a run URL. When the tools are present and you ask what happened in a particular run, `cypress-cloud-mcp` is the skill intended to answer.